Mei's build pipeline validates her Claude Code plugin in strict mode. It began failing the day she added a logo and support link, though the same check passes on her laptop.

The difference is probably the Claude Code version. `icon`, `documentationUrl`, `supportUrl`, `privacyPolicyUrl`, and `termsOfServiceUrl` are the fields that Anthropic's directory reads for a plugin's listing. On Claude Code v2.1.281 or later, `claude plugin validate` doesn't report them as unknown in `plugin.json`. Earlier versions print an `Unknown field` warning for each one, and a `--strict` run fails on those versions. Mei should move the pipeline to v2.1.281 or later.

Placement matters as well. These five fields belong only in `plugin.json`. If she copies them into a marketplace entry, `claude plugin validate` reports each one there as an unknown field.